A commercial print shop's job-queue server answers over HTTPS with a certificate bought from a public certificate authority (CA). The developer changes the internal address to `https://` and wonders whether anything else is needed for Claude to reach it.

One more setting is required. On a Claude Enterprise MCP (Model Context Protocol) tunnel, an `https://` route needs either `include_system_cas` or a mounted `ca_file` in the proxy settings. For a public CA, or a CA that you added to the proxy's image, set `upstream.tls.include_system_cas` to `true`. The dots stand for nested keys, so on Docker Compose `config/mcp-proxy.yaml` gets:

```yaml
upstream:
  tls:
    include_system_cas: true
```

With chart values, place the same block under `gateway.config`. Reuse the `upstream` key if one exists, since all routes share these settings. Any other private CA calls for `upstream.tls.ca_file` instead.